# Troubleshooting: Claude Code ignores a setting I set

**Symptom.** You added a key to a Claude Code settings file, and Claude Code behaves as though the key isn't there.

**First check.** Run `/status` inside Claude Code to see which settings files it loaded. The explanation then falls into one of three groups.

**1. Something else sets the same key.** The competing source may be a settings file at a higher level, JSON passed with `--settings`, or a managed source from your organization. A command line flag or an environment variable can also override a key, which is decided key by key.

A related case involves security. For a few keys, Claude Code honors the restrictive value no matter which file holds it. If a project file sets `disableClaudeAiConnectors` to `true`, it stays on even though another level says otherwise.

**2. The file can't set that value.** Two cases are worth checking:

- `permissions.defaultMode` set to `auto` or `bypassPermissions` has no effect in project settings (`.claude/settings.json`) or local settings (`.claude/settings.local.json`). Move it to user settings (`~/.claude/settings.json`) or managed settings, or pass `--permission-mode` when you need it for a single session. Before v2.1.257, `bypassPermissions` took effect from any file, so a project or local file that worked on an earlier version no longer sets it.
- A telemetry export variable inside the `env` block of a project or local file is likewise not applied. A few off values are the only exception.

**3. The file didn't load.** Look for invalid JSON or a value that Claude Code rejected. Running `claude doctor` lists the settings entries that were rejected.